Saving a contact or organization that already exists in Common Room updates the record, because both types upsert. Each write is preceded by a request for the user's permission and a preview of the records, fields, values and any segment involved. A new segment is created only after `commonroom_list_objects` has been checked for an existing one. Claude then states what was saved and gives the reason for anything rejected. These instructions come from the account-research skill of the Common Room plugin in Anthropic's knowledge-work-plugins repository.